Ravi supports staff at an engineering consultancy on Claude Enterprise, which has adopted unified Claude, the merged chat and Cowork experience. Two requests arrive. A site engineer can't use her office computer through Claude from the web or her phone. An office manager wants the same report run every Monday but can't set that up.

For the engineer, Ravi checks Remote control in Organization settings. He also checks whether Require Trusted Devices needs her to verify the device. For the office manager, the setting is Scheduled tasks.

Both cases share one rule: he checks the organization setting and the member's role. Looking at only one level can miss the cause, so after confirming that the organization has the feature on, he opens each person's role and looks there too.